Halfway through a run, Aisha, who manages a customer support team, realizes her agent has no access to the notes she wanted it to carry between runs. She asks whether she can plug those notes in now.

She cannot do so for that run. In Claude Managed Agents, such notes live in a memory store, and a memory store can be attached to a session (one run of an agent) only at creation time. Aisha has to create a new session with `POST /v1/sessions` and include the store in the `resources` array, as the launch-your-agent skill's API reference shows:

```json
"resources":[{"type":"memory_store","memory_store_id":"memstore_...","access":"read_write","instructions":"..."}]
```

The `memory_store_id` identifies the store, and `read_write` access lets the agent update it across runs. She adds this entry to her launch script so that each future session is created with the store attached.